**Q: Does `allowed_ips` add to the private ranges that a Claude Enterprise MCP tunnel's proxy can already reach? I was going to list just our one new subnet.**

It replaces them. Once you set `allowed_ips`, the default private ranges no longer apply, so the list has to cover every server that you route to. The list belongs under an `upstream` key that sits beside `routes`, within `gateway.config` in the Helm `values.yaml`, and it limits the addresses that the proxy (`mcp-proxy`) can reach.

```yaml
gateway:
  config:
    routes:
      search: http://10.0.12.7:9000
    upstream:
      allowed_ips:
        - 10.0.12.7/32
```

Use the narrowest IPv4 ranges that still include your routed servers. Tight ranges protect against server-side request forgery.